**Q: I'm new to tool use with Claude. Do I really have to write the loop that catches tool calls, runs my function and sends the result back?**

No. The Claude SDKs include a beta helper called the tool runner that does this for you. The cycle you describe is called the agentic loop: Claude asks for a tool, the tool runs, and the result goes back to Claude. The tool runner takes over that loop, along with error wrapping and type safety. You define your tools with the SDK's helpers and hand them to the runner, instead of handling tool calls, tool results and conversation state by hand.